Nothing would boot at a moving company after a bad release, so the backup went in before anyone could check which quote agents were on hold. The servers now answer and show two held agents, but a dispatcher remembers freezing a third yesterday.

A restored self-hosted Claude Managed Agents database knows only the pauses that existed when the backup was made. Later ones are missing from the list. As an administrator, the developer:

1. Reads every page of `GET /v1/agents?include_archived=true` and writes down the agents with `status.type` `pausing` or `paused`.
2. Pauses all agents, including archived ones.

Unpausing comes later and case by case. An agent that isn't on the written list is released only when the team is sure that it wasn't paused before the restore. If there's doubt about the dispatcher's third agent, it stays paused.